**Which plugins a Claude Tag Bundle rejects by origin**

A plugin that belongs to an individual member can't go into a Bundle, because only organization-owned or Anthropic-published plugins qualify. Publication by Anthropic isn't always enough: the addition fails if your organization hid the plugin's Anthropic marketplace, and some such plugins require someone to add the marketplace or approve the plugin in claude.ai beforehand. Anything withheld by content scanning is refused as well. Update Bundle Plugins reports each case as `400` with `plugin_not_available` in the Claude Tag API, a beta for Claude Enterprise organizations only.